A camping-gear rental site added many agents for the summer rush. Today the review page on its self-hosted Managed Agents server reads "Risk detection limit reached", and the usual alert email never came.

Both symptoms have one cause. Risk detection, which reviews agent sessions and flags high-risk ones, has a daily spend limit, and a check that reaches it sends no email. The page can also show **Couldn't check any sessions**.

The limit resets at 12:00 AM UTC. After that time, the developer clicks **Run check** or lets the daily check run. To keep the busy season from hitting the limit again, an administrator can select fewer agents, for example by leaving out the ones that only suggest tent sizes.